`max_retries` sets how many times the Anthropic Python SDK retries a failed Claude API request. It can be given to the client constructor, or passed to `with_options()`, the method that overrides settings for a single call without mutating the client. A value of `0` disables retries.

```python
import anthropic

client = anthropic.Anthropic(max_retries=0)  # retries disabled

client.with_options(max_retries=5).messages.create(
    model="claude-opus-5-6",
    max_tokens=1024,
    messages=[{"role": "user", "content": "Hello"}],
)
```